# Test plan: a client for Security posture results

The client under test calls the Compliance API at `GET /v1/compliance/organizations/{organization_id}/security_posture`. Responses are mocked, and errors use the standard Compliance API body.

**Malformed requests (400 `invalid_request_error`)**

Mock each cause: `anthropic-version` missing or invalid, a query parameter present, and the Compliance API not enabled for the parent organization. The client must surface `error.message`, which names what to fix.

**Waiting and retrying**

| Mocked response | Expected behavior |
| --- | --- |
| 429 `rate_limit_error` | Waits for `retry-after`; logs `error.message`, which distinguishes the shared limit from the endpoint's lower one |
| 503 `overloaded_error`, `error.details.error_code` of `posture_evaluation_failed` | Waits for `retry-after`, retries; flags one support contact if an organization repeats it on later runs |
| 503 lacking `error_code`, or 504 `timeout_error` | Uses exponential backoff |

**404 `not_found_error`**

One mock is enough, since all causes share a body. It stands for a non-UUID value; an unknown or deleted organization; the parent's own ID; another parent's organization; and one outside a single-organization key's coverage. It equally stands for an organization off Claude Enterprise or without Security posture (a Claude Console organization, for instance), a turned-off Security posture page, and an organization the endpoint does not serve. Availability might also have been uncheckable, so assert that the organization stays eligible for a later run.

**`comments_status` parsing**

The endpoint returns `not_enabled` or `not_permitted`, but the parser should accept the full schema:

- `available`: a `null` comment means none exists or it was saved moments ago.
- `requires_organization_key`: the key was not created in the organization; no retry is scheduled.
- `unavailable`: a later request might work, though some causes persist until the customer acts.
- An invented value: handled as `unavailable`.